**The default SessionEnd hook budget in Claude Code**

The SessionEnd hook budget is the time Claude Code allows SessionEnd hooks to run, and by default it is 1.5 seconds. Claude Code raises it automatically to the highest per-hook `timeout` configured in settings files, with a ceiling of 60 seconds. Hooks provided by plugins are an exception: their timeouts do not raise the budget. The environment variable `CLAUDE_CODE_SESSIONEND_HOOKS_TIMEOUT_MS` overrides the budget with a value in milliseconds.